**Q: Two odd things with Claude Approvals in observe mode: one PR's check says Withheld, and another PR, which targets a release branch, has no check at all. Are these bugs?**

Both are known cases in observe mode, where the Claude Approvals check otherwise ends neutral and GitHub counts it as passing.

A title that says Withheld means Approvals is holding back a passing check. One reason is that another open pull request has the same latest commit. Open the check's summary to learn what clears it.

The missing check comes from the target branch. In observe mode, a pull request that targets anything other than the default branch gets no Claude Approvals check, unless it changes a policy or classifier file.